**Surely Claude Code exits with an error if my `--mcp-config` has a bad entry? My CI only checks the exit code.**

It doesn't, so the exit code alone won't catch this. Claude Code validates each `--mcp-config` entry at startup and skips any entry that fails validation, for example a `url` entry with no `type`. The `claude -p` run then continues and exits cleanly without that MCP server.

To catch a server that never loaded, run with `--output-format stream-json` and check two fields of the `system/init` event, which reports session metadata. `mcp_servers` lists the servers in the session, and `mcp_server_errors` lists the `--mcp-config` entries that validation skipped. Make your CI step fail when `mcp_server_errors` holds any entries.